An application using Claude API citations receives the exact wording of each cited passage without that wording adding to the output token count. This holds whether the passage comes from a PDF, where the citation type is `page_location`, or from a plain text document, where it is `char_location`. The field that delivers the passage in either case is `cited_text`.